Why might output tokens climb after an application stops seeing preserved-thinking 400 errors from the Claude API? One explanation is repeated work. If earlier `thinking` blocks are discarded because the conversation before them was edited, Claude Mythos 5.2, like other preserved-thinking models, has to re-create reasoning that it can no longer read. The discarded blocks carry no charge, but the re-created reasoning can add output tokens. This is the cost attached to the opt-in `drop_block` behavior.